A hotel front-desk manager asked for faster group check-in months ago. She first had to persuade someone on the product team to write it up. The request then became a backlog entry, then user stories with story points, then a topic in refinement meetings. What engineering received barely resembled her request.

This is the weakness of the traditional software development lifecycle (SDLC) that Anthropic's AI-native SDLC playbook addresses. Ownership transfers at every handoff, so the result ends up several steps removed from what the originator meant.

In the AI-native approach, the manager brainstorms with Claude herself and writes the outcome down as intent.md, a Markdown proto-spec in her own terms. She does not need to convince a product team member to author it with her or for her. Processes that repeat are encoded as skills.